**Q: I assume the first step is to try my task as one plain agent call before picking any workflow pattern. Is that what Anthropic recommends?**

It is. In "Common workflow patterns for AI agents—and when to use them" (March 5, 2026), Anthropic says to attempt the task as a single agent call before choosing among sequential, parallel and evaluator-optimizer workflows. If the result meets your quality bar, you are done and need no workflow. If it doesn't, work out where it falls short, because that shortfall tells you which pattern to reach for. The article adds that the right pattern depends on your task structure, quality requirements and resource constraints.